Elin is a solo game developer whose Node script has an agent rebalance item stats in her config files. Her current fallback is a manual copy of each file, and she would like the script to remember the starting point itself. With file checkpointing in the TypeScript Claude Agent SDK, that starting point is the UUID of the first user message. She iterates the `query()` response with `for await` and saves it:

```typescript
import { query } from "@anthropic-ai/claude-agent-sdk";

const response = query({
  prompt: "Rebalance the item stats in items.ts",
  options: {
    enableFileCheckpointing: true,
    permissionMode: "acceptEdits" as const,
    extraArgs: { "replay-user-messages": null }
  }
});

let checkpointId: string | undefined;

for await (const message of response) {
  if (message.type === "user" && message.uuid && !checkpointId) {
    checkpointId = message.uuid;
  }
}
```

Checking `!checkpointId` keeps only the first UUID, which matters because a user message that carries a tool result isn't a checkpoint. The `replay-user-messages` argument is required for UUIDs to appear. She later passes `checkpointId` to `rewindFiles()`.